Eight of the tools in the Questrade MCP server, a plugin listed in the Claude marketplace that connects Claude to a Questrade brokerage account, concern accounts and portfolios. They are `list_accounts`, `get_portfolio`, `get_positions`, `get_balances`, `get_balance_sheet`, `get_balance_sheet_account`, `get_account_activities` and `get_order_history`. One of these names begins with `list_`, and the other seven begin with `get_`.